**Q: My hunch is that agents are tougher to evaluate than a plain prompt because there are more places for things to break. Is that Anthropic's reasoning in its "Evals for AI Agents" webinar?**

That matches how Anthropic explains it. The description of the webinar says the hard part is that the products people are shipping now aren't single prompts. They are agents that call tools, retrieve context and take several steps before a customer sees any output, and there is "a different way to fail at each step." A tool call, a retrieval and each later step can therefore go wrong in its own way. The webinar covers why single-turn evals miss most of what goes wrong in an AI agent, and what to measure instead.